An organization that uploads many large datasets for Claude's code execution tool has two ceilings to plan around. No single file may exceed 500 MB, and everything the organization stores may add up to 1 TB at most. Short-lived files can free their space automatically, because content leaves the quota after the file's `expires_at` time. These are the storage limits of the Claude Files API.